Binder Gauntlet, the Claude Code skill and guide for designing de novo miniprotein binders (`binder-gauntlet/README.md` in the GitHub repository anthropics/life-sciences), runs on its program's Standard Use grant. The guide describes de novo binder design against a human therapeutic target with open-source tools as mainstream discovery computational biology. It names two published categories as the closest fit: "Drug and countermeasure discovery and preclinical support" and "Bioinformatics, computational biology, and research data infrastructure". Whether a particular organisation's work is in scope, however, is decided by the use case that organisation declared and had approved.